An application that signs with SigV4 and calls Claude in real time on Claude Platform on AWS can get its permissions from a custom IAM policy with two resource scopes. On `"*"` go workspace listing and the STS actions: the statement below covers two of them, and `sts:GetWebIdentityToken` is also allowed on `"*"`, optionally with conditions. On workspace ARNs go five `aws-external-anthropic` actions: `GetWorkspace`, `ListModels`, `GetModel`, `CountTokens` and `CreateInference`.

```json
{
  "Effect": "Allow",
  "Action": ["aws-external-anthropic:ListWorkspaces", "sts:TagGetWebIdentityToken"],
  "Resource": "*"
}
```